**Placement of `inference_geo`: Managed Agents and the Messages API**

`inference_geo`, the setting for the geography that serves model requests, appears in a different place in each of two Claude APIs. The Messages API takes it as a top-level request parameter. Claude Managed Agents always nests it inside the `model` object and never accepts it as a top-level field.

```json
{"model": {"id": "claude-opus-5-6", "inference_geo": "us"}}
```